**What PreModelSwitch does not see**

PreModelSwitch, a hook event in Claude Code v2.1.251 or later, covers model switches that a user or client requested. It does not run for switches that Claude Code makes on its own. An automatic model fallback is one such case, and restoring the model when a session is resumed is another. Those changes are delivered only to PostModelSwitch hooks, which run after the session's model changes.